Ingrid runs long refactoring jobs in Claude Code cloud sessions. She came across the variable `CLAUDE_AUTOCOMPACT_PCT_OVERRIDE`, added it with her preferred number to her cloud environment's variable list, and started a fresh session. Nothing behaved differently, so she tried quoting the value and starting again.

No formatting change will help. A cloud environment is the configuration a cloud session runs in, and its variables normally reach the session. However, a cloud session also sets some variables on its own at startup, and `CLAUDE_AUTOCOMPACT_PCT_OVERRIDE` is one where the session's value overrides whatever the environment defines. Adding that key to the environment therefore has no effect, and Ingrid can delete the line. Her other entries, such as `NODE_ENV=development`, are read as usual.